A founder of a small coffee subscription company has a mixed list: find a time to meet a supplier, estimate next quarter's sales, and get a rough web tool built. She assumes an assistant could handle the first item only, and wonders how large a job she can hand over.

Anthropic says that Claude Duet, its app where Claude works as a proactive agent, takes tasks "of all shapes." At the simple end is administrative work such as scheduling meetings. At the complex end Anthropic lists building dashboards with dozens of tools, creating financial or sales forecasts, prototyping, and building web apps. Each item on her list matches a listed kind. She describes a task in a short message, Claude Duet works out which apps and steps to use in the background, and she is notified when it is complete or needs review.